**A rejected beta header and the 4.5 model cutoff**

Tool search in the Claude Agent SDK needs a beta header, and the serving stacks of some older models refuse it. For those models the SDK puts tool definitions in context upfront, regardless of the `ENABLE_TOOL_SEARCH` environment variable. The cutoff falls at Claude Opus 4.5, Sonnet 4.5 and Haiku 4.5: these and later models discover tools on demand by default. This rule belongs to Google Cloud's Agent Platform. In versions preceding Claude Code v2.1.221, every model on that platform had tool search disabled until `ENABLE_TOOL_SEARCH` was set.